Three travel blogs have given Daniel, a bus mechanic heading abroad for the first time, three different answers about how much to leave on the table after dinner. Claude's Research feature suits this question. Research searches across multiple sources and produces a complete report, so he can learn a destination's customs, etiquette and practical details before arriving without depending on one writer's opinion. For Lisbon, he could send:

"Research practical local knowledge for Lisbon. What should I know about tipping culture, restaurant etiquette, how transit actually works, common tourist mistakes to avoid, and any customs I should respect? I want the full picture from multiple sources, not just one travel blog's take."

It works well as a follow-up once Claude has built his daily itinerary.